**Settings** > **Organization** in the Claude Console shows which Anthropic organization you're in. For Claude Models on Google Cloud (Anthropic managed), look at the **Google Cloud project number** row, which must show your project's number, not its ID. If the page lacks that row, you're probably in another organization. The check is useful before setting up Enterprise Frontier Safeguards (beta), since Console links follow the browser's signed-in organization.